**Zero tokens reported for a request that returned a summary**

A log line showing 0 input tokens and 0 output tokens for a successful summary request is expected behavior. Claude generated no reply on that request, so the top-level `input_tokens` and `output_tokens` have nothing to report. This happens with on-demand compaction, the Claude Messages API beta (`compact-2026-09-04` header) in which an application asks for a conversation summary at a moment it chooses. The zeros don't mean the call was free. Accurate accounting for the conversation comes from adding up the entries in `usage.iterations`.